# Decision guide: `query()` or `ClaudeSDKClient` in the Claude Agent SDK for Python

The Claude Agent SDK for Python has two entry points to Claude Code. Three questions separate them.

**Is the job to send a prompt and read the messages that come back?** Then `query()` fits. It is an async function that returns an `AsyncIterator` of response messages:

```python
import anyio
from claude_agent_sdk import query

async def main():
    async for message in query(prompt="What is 2 + 2?"):
        print(message)

anyio.run(main)
```

**Does the application hold an interactive conversation?** `ClaudeSDKClient` supports bidirectional, interactive conversations with Claude Code. Sending and receiving are separate steps inside an async context manager, where `options` is a `ClaudeAgentOptions` object:

```python
async with ClaudeSDKClient(options=options) as client:
    await client.query("Greet Alice")
    async for msg in client.receive_response():
        print(msg)
```

**Are custom tools or hooks needed?** Choose `ClaudeSDKClient`, which, unlike `query()`, additionally enables both, and each can be defined as a Python function. A custom tool is a function offered to Claude, which invokes it when needed. It is implemented as an in-process SDK MCP server running inside the Python application itself, which removes the separate process that a regular MCP server requires. A hook is a function that the Claude Code application, not Claude, invokes at specific points of the agent loop.

| Need | Entry point |
|---|---|
| Query Claude Code and iterate over the response messages | `query()` |
| Bidirectional, interactive conversation | `ClaudeSDKClient` |
| Custom tools written in Python | `ClaudeSDKClient` |
| Hooks written in Python | `ClaudeSDKClient` |

The module-level `query()` function is iterated directly, whereas the client's `query` method is awaited and its reply is read from `receive_response()`.